With tool search, an agent on the Claude API does not carry the schema of every tool in its context from the first turn. Claude searches the available tool set and loads only the schemas that are relevant to the request at hand. A schema here is the definition that describes a tool and its arguments. The feature suits agents whose tool set is large while any single request calls for just a few of those tools.